An API developer, Wen, sees requests from agent sessions reach her service without a header that the calling code clearly sends. She suspects something in between alters them and wants to find which rule modifies traffic.

The Claude Compliance API records this for agent proxy rules, which decide what happens to a session's matching outbound requests. Both `ccr_agent_proxy_rule_created` and `ccr_agent_proxy_rule_updated` activities can carry `mutation_kinds`, an array of the kinds of change the rule makes to requests it allows. Its values are "inject_credential", "route_to", "set_header", "strip_header" and "unspecified".

```
GET /v1/compliance/activities?activity_types[]=ccr_agent_proxy_rule_created&activity_types[]=ccr_agent_proxy_rule_updated
```

Wen keeps the entries whose `mutation_kinds` contains "strip_header". Each kind is listed only once, so the array tells her which types of change a rule makes, and the `rule_id` beside it identifies the rule.